**Which stream event reveals a Claude API refusal?**

A chat interface that renders Claude API output as it streams may have text on screen before a refusal arrives. The text is not the place to detect it. The stop reason and the refusal's details travel together in one event, nested under its `delta`, and that event is `message_delta`. In Python, with `event` as a parsed `message_delta` event:

```python
delta = event["delta"]
if delta["stop_reason"] == "refusal":
    details = delta["stop_details"]
```

Output shown before the refusal is incomplete, so the interface should discard it.